Before committing to a design in which several agents share the work of reviewing construction bids, a contractor-software team asks two questions: can they run it through their existing cloud account, and is it generally available?

The capability they want is multiagent orchestration, which lets one agent coordinate others in a session. It belongs to Claude Managed Agents and is a beta, used with the beta header `managed-agents-2026-04-01`. Four platforms offer it, all in beta: the Claude API, Amazon Bedrock, Claude Platform on AWS, and Claude Models on Google Cloud (Anthropic managed).

If the team's account is on Amazon Bedrock, one restriction applies: the agent's `multiagent` block takes only the `coordinator` type there, without the `multiagent_20261001` type or advisor models.